Context rot is the observation that model performance degrades as context grows. Anthropic's guide "Using Claude Code: session management and 1M context" (April 15, 2026) gives two causes: attention gets spread across more tokens, and older, irrelevant content starts to distract from the current task. Context here means the contents of the context window, which is everything the model can see at once. The guide describes the impact that using context has on performance as slight.